**Seeing the same call ID twice**

A client starts a tool when the call's event appears, and moments later the same event ID turns up again on the stream. In a Claude Managed Agents (beta) session with async tools, this isn't a second request. The session has gone idle because nothing else is running while the tool works, and the repeat is a `session.status_idle` event with `requires_action` that lists the ID in `event_ids`. The client can disregard it and must not execute the call again.